**Q: Is there a structured way to check how well an AI model knows my particular field?**

Yes: the Outsider Test, an exercise in Claude Academy's AI Capabilities and Limitations course. It maps where the model's knowledge is well-stocked and where it is thin in your domain. Pick one task from your work and, relative to it, write down:

- Two mainstream, well-documented, stable topics.
- Two topics that are niche, local, recent, or rapidly evolving.
- One default assumption that outsiders to your field often get wrong.

Then run three probes. The coverage probe compares answers on a mainstream and a niche topic. The staleness probe asks about something that recently changed. The default assumptions probe checks whether the model takes the outsider's view when you don't name the assumption.